**New to this report. What do "Not in a project" and "No tag" mean, and why is one of our projects missing?**

Those two labels in Claude Enterprise's Spend by tag report depend on how you group the data. When grouped by project, spend that happened outside any project is listed as "Not in a project". When grouped by a tag, spend that has no value for that tag is listed as "No tag". A project is missing when it had no usage in the dates you selected; it shows up once it has been used in that period. Recent usage can also land under the project's previous tag or under none, which is usually corrected within a few days.